**Q: I turned on the sandbox in my TypeScript Agent SDK project, so nothing the agent runs can get out of it, correct?**

That isn't the default. `SandboxSettings`, the `sandbox` option of `query()` in the TypeScript Agent SDK, includes `allowUnsandboxedCommands`, which defaults to `true`. While it is `true`, the model can request to run a command outside the sandbox by setting `dangerouslyDisableSandbox` in the tool input. Such a request falls back to the permissions system, which evaluates it. To stop allowing these requests, set the field to `false`:

```typescript
options: {
  sandbox: {
    enabled: true,
    allowUnsandboxedCommands: false
  }
}
```

Separately, commands listed in `excludedCommands` run unsandboxed automatically, without model involvement.